**`get_session_info()` in the Python Agent SDK**

`get_session_info()` reads the metadata of one session by its UUID in the Python Agent SDK, without scanning the full project directory. It is synchronous and returns immediately. The result is an `SDKSessionInfo`, the SDK's session metadata type, or `None` if the session is not found. `directory` is an optional project directory path, and all project directories are searched when it is omitted. The function is useful when a session ID is already known from a previous run.

```python
def get_session_info(
    session_id: str,
    directory: str | None = None,
) -> SDKSessionInfo | None
```